**How long does Claude Enterprise keep our conversations, and is there a way to pull them out or monitor activity?**

Retention follows your organization's own policy: Claude Enterprise keeps conversations according to the policy you have. Documenting your data retention policies is one of the items on the pre-launch checklist, so settle it before rollout.

To get conversations out, use the Compliance API, which makes them exportable. The Compliance API has a second role as well: it provides activity logging for security monitoring, alongside Audit Logs. Configuring access to both the Compliance API and Audit Logs is another step to complete before launching Claude to your organization.